"Allowed" sounded like permission. A developer of a genealogy-research helper reformats dates in older messages on every turn, notices `thinking_mismatch_allowed` coming back from the Claude API, and concludes that the reformatting is approved.

The result says something narrower. Preserved thinking includes a prefix check, which tests whether the conversation before a replayed `thinking` block is still the same as when the block was produced. When `prefix_mismatch_behavior` is left unset, the check may be only recorded, and `thinking_mismatch_allowed` is what marks that case. A later request can get a 400 instead.

Because the defaults vary by model and surface, the developer should give `prefix_mismatch_behavior` an explicit value, `"error"` or `"drop_block"` (the latter needs `adaptive` thinking), and monitor the entries or the 400s. Ending the reformatting of already-sent messages removes the edit itself.